**My plan is to poll Get Deployment Run on the Claude API to watch my Managed Agents session move along until it finishes. Good approach?**

That won't work, because a deployment run doesn't follow the session. The beta endpoint `GET /v1/deployment_runs/{deployment_run_id}` returns a `BetaManagedAgentsDeploymentRun`, a persistent, append-only record of one deployment execution. What it captures is the outcome of session creation: success or failure. Session lifecycle tracking is explicitly outside its job, so repeated polling of the run will not show you the session's progress or completion.

The run answers a different question: did this execution manage to create a session? The example response includes a `session_id` field and an `error` object with `message` and `type`.